**Finance asked me to trim spend, and `medium` effort on Claude Sonnet 5 sounds like a big downgrade from the default we had on Claude Sonnet 4.6. Is it?**

Less than the name suggests. As a rough mapping, Claude Sonnet 5 at `medium` is comparable in intelligence to Claude Sonnet 4.6 at `high`, which was that model's default. The `medium` level of the effort parameter is intended for cost-sensitive use cases like yours, where you accept some loss of intelligence to reduce token usage.

Keep an eye on your hard workloads. Should Claude Sonnet 5 under-think on them at `medium`, the first lever is a higher effort level. Prompting directly for more thinking comes second, for when you need finer control.